**Omitting the user profile: a permanent error in EFS**

The customer's user profile is a setting that Enterprise Frontier Safeguards (EFS) on Claude Platform accepts only at the moment you connect a bucket that the customer holds. In the Claude Console you select it in the **Connect storage** dialog box, and in the Admin API you send it as `user_profile_id`. It can't be added once the connection exists. Leaving it out means that data from other customers can end up in that bucket.